The name, logo, and requests that customers see on Claude's approval page come from a registration that the developer made with Anthropic. The product's client ID comes from the same registration, which is created in the Claude Console by someone with the Admin role in the developer's Claude organization. Within the Claude Platform OAuth beta, this registration is called the OAuth app.